A developer at a bicycle retailer wants her support agent to carry notes about recurring repair questions between runs. Her test with Managed Agents on a cloud environment worked with a memory store attached. When she points the same setup at an environment running on the company's own machines, creating the session fails.

Her account uses Claude Platform on AWS, the Anthropic-operated route to Claude with AWS authentication and billing. There, sessions on self-hosted environments cannot attach memory stores. The attempt is rejected at session creation, which is why the failure shows up before the agent does any work. Sessions on cloud environments attach memory stores as usual.

She has two workable setups on this platform. If the memory store matters most, she creates the session on a cloud environment. If the self-hosted environment matters most, she creates the session without a memory store attached.